**Q: Quick one for a procurement spreadsheet: model ID, launch price and launch platforms for Claude Opus 5?**

Claude Opus 5 has the model ID `claude-opus-5` and launched on July 24, 2026. Its launch price was $5 / $25 USD per MTok (million tokens), the same as Claude Opus 4.8, so the newer model carried no price premium even though Anthropic described it as a step-change improvement over Claude Opus 4.8.

At launch it was available on five platforms:

- Claude API
- Claude in Amazon Bedrock
- Claude Platform on AWS
- Claude Models on Google Cloud (Google managed)
- Claude in Microsoft Foundry

Claude in Amazon Bedrock and Claude Platform on AWS were listed as two separate entries, so give each its own row.